**Someone left `capp_011CZkZjLP1cWxj5EtMmdgbq` in a deploy script with no comment. Quickest way in Python to see which Claude Tag Bundle that is?**

Pass the ID to `retrieve`, which reads that single Bundle, and print its name:

```python
import anthropic

client = anthropic.Anthropic()

bundle = client.beta.organization.claude_tag.bundles.retrieve(
    "capp_011CZkZjLP1cWxj5EtMmdgbq"
)

print(bundle.display_name)
```

The `capp_` prefix marks the ID of a Bundle, a named set of access such as connectors, repositories, and plugins that Claude can use in Slack. `bundle.display_name` holds the readable name, for example "Support tools". This Python SDK call belongs to the Claude Tag API, a beta limited to Claude Enterprise organizations, and the Enterprise Admin API key in `ANTHROPIC_API_KEY` needs the `read:claude_tag` scope.